**My protocol_complete.md from the clinical-trial-protocol skill came out at around 8,000 lines and 900KB. That seems huge to me, but I think it's within the normal range. Right?**

That is within range. The clinical-trial-protocol skill in Anthropic's anthropics/healthcare repository expects the concatenated file, `waypoints/protocol_complete.md`, to be about 500KB-2MB in size and about 5,000-15,000 lines long, with all 12 protocol sections in it. A file of 900KB and 8,000 lines fits both figures. The numbers are approximate expectations, and Step 5 of the skill checks size and line count right after concatenation to confirm that all content from the three section files was included. It then separately confirms that every one of the 12 section headers is present.